**When someone answers a question card by typing**

Mei's travel-planning app shows a multiple-choice card when Claude needs a decision. Many users tap an option, change their mind and type a fuller answer in the chat box. She does not want Claude to act on the half-finished taps.

In the Claude Agent SDK for TypeScript, the card comes from the AskUserQuestion tool, and such answers are marked `replied_in_chat`. Two releases shaped the handling. Version 0.3.348 changed these answers to wait up to 10 seconds for the user's message before Claude responds. Version 0.3.349 changed it again: Claude is told to wait for the user's message, and auto mode ignores the picks made on the card until that message arrives.

Mei uses 0.3.349 or newer, has typed replies marked `replied_in_chat`, and makes sure that the typed text is delivered as the user's message.